A brand protection manager at a clothing label spends her days on logos and takedown notices. A colleague forwards her an idea for a new zipper mechanism and asks her to run it through their legal assistant. Her team's practice profile in the ip-legal plugin shows trademark work only, with no patent practice. In that case the `/ip-legal:invention-intake` skill from Anthropic's claude-for-legal repository tells Claude to say that this is the wrong tool and to route her elsewhere. The same instruction applies when the profile shows a copyright-only practice. The skill screens invention disclosures to decide whether they warrant a prior-art search and patent counsel review, and it relies on patent details in the profile such as filing strategy. Claude checks the profile first, so the mismatch surfaces before the disclosure is read.